A hotel-booking platform files an incident ticket each time Anthropic reports that one of its storage buckets failed a check. One morning the queue holds two identical tickets for what turns out to be a single notice, and two engineers start on the same problem.

Repeats are possible with organization webhooks, which are in beta on the Claude API and send events about your organization to a registered URL. An endpoint might receive one event more than once. Every copy has the same event `id`, and that value matches the `webhook-id` header, so the handler can read it from either place.

The team should deduplicate on that value: store each `id` after handling it, and when a stored `id` shows up again, return `2xx` and skip the ticket. Event type is the wrong key, because two separate `external_storage.failed` events can arrive in a row.